A wedding photographer hands over a brief for twelve posts and forgets to mention that she is traveling the week of the 15th and wants nothing published then. When should that mistake surface?

At Checkpoint 1 of the canva-creator skill, part of Anthropic's small-business plugin. Checkpoint 1 is calendar approval: the skill tells Claude to present the calendar table first and wait for an explicit "looks good" before making a single Canva API call, such as `POST /autofills`.

The skill's gotchas file calls the calendar checkpoint "the cheapest place to catch misalignment." Generating 10+ designs takes API calls, time and the owner's attention, and that work is discarded if the dates or channels are wrong or the owner changes her mind about a theme. Reading the table first, the photographer can remove that week before any design exists.